While assembling a results file by hand, a graduate student labels half of his runs "baseline" and the other half "skill on", since those words make sense to him. He wonders whether any label will do.

It will not. In `benchmark.json`, the Benchmark mode output of the skill-creator skill in Anthropic's claude-plugins-official repository, each run's `configuration` field must be `"with_skill"` or `"without_skill"`. The reason is that the viewer, which reads this file, uses this exact string for grouping and color coding.

He relabels the runs that used the skill:

```json
"configuration": "with_skill"
```

and the runs that did not:

```json
"configuration": "without_skill"
```

Both values are lowercase with an underscore, and the same two names appear as keys in the file's `run_summary` object.